**Second call, same cached system prompt, and `cache_creation_input_tokens` dropped to 0. Did I break prompt caching?**

That zero is what success looks like. With Claude's prompt caching, a request that reuses a cached system message within the cache lifetime (5 minutes by default) has nothing new to write, so `cache_creation_input_tokens` is 0. The tokens move to `cache_read_input_tokens`, which should equal the size of the entire cached system message, including any document you placed in it. Meanwhile `input_tokens` still covers only the user message, which sits after the `cache_control` breakpoint. To check, compare the two responses: the amount reported as cache creation on the first Messages API request appears as cache read on the later one.